**Translating Zod 3 schema calls for an SDK v2 MCP server**

Schema code that contains `.strict()`, `z.nativeEnum` or `z.string().email()` is written against Zod 3 APIs that have been replaced. To reject unknown keys, write `z.strictObject({...})`. For a TypeScript enum, write `z.enum(MyTsEnum)`. Email, URL and UUID strings become `z.email()`, `z.url()` and `z.uuid()` respectively. The mcp-builder skill's Node/TypeScript guide lists these changes because v2 of the MCP TypeScript SDK works with Zod 4, imported as follows:

```typescript
import * as z from "zod/v4";
```